**Q: Halfway through a task I can see Claude Code heading the wrong way, and I also forgot to mention something important. Do I have to sit and wait until it's done?**

You don't have to wait. Claude Code works in an agentic loop of gathering context, taking action and verifying results, and you can step in at any point in that loop. Three kinds of intervention are open to you: you can add context, you can interrupt, or you can steer the model toward your goal. In your case, supplying the forgotten detail is adding context, and correcting the wrong direction is steering. Neither has to be held back until Claude finishes and waits for the next prompt.